**Q: I've been writing software for years and prefer to build things by hand. Is it true that an Agent Skill for Claude is nothing more than a directory with a Markdown file in it?**

That is accurate. Anthropic tells developers who want full control that skills are "just folders with a SKILL.md file containing instructions in Markdown." The folder can hold more than that one file: you can add reference files, executable scripts or code, whatever Claude needs to do the job. Anthropic's example internal-comms skill works this way, with its SKILL.md pointing Claude to guideline files such as `examples/3p-updates.md`. The alternative to building by hand is to describe the skill and have Claude generate the structure.